**Q: Do both kinds of message thread request treat async tool results the same? I'd expect identical validation on one endpoint.**

They share `POST /v1/messages` and the `message-threads-2026-08-12` beta header, but they differ here. A create request (`"thread": {"type": "create"}`) carries the full conversation, and any result that would be accepted with no `thread` field is accepted there as well. A continue request (`"type": "continue"` with `previous_message_id`) sends only the new messages and gives no such guarantee. When it carries a result, it can return a 404 with code `thread_not_found`, even on a thread you just used.

That difference is why a replay works: a result that a continue request couldn't deliver goes into a new create request, built from your own copy of the conversation.